**Converting my yes/no Claude moderation function to risk scores in Python. What changes in the response format and the parsing?**

The Boolean `violation` field gives way to a numeric `risk_level`, and the explanation is tied to a score above 0. Anthropic's `assess_risk_level` prompt (an f-string, hence the doubled braces) says:

```text
Respond with ONLY a JSON object, using the format below:
{{
  "risk_level": <Numerical field denoting the risk level>,
  "categories": [Comma-separated list of violated categories],
  "explanation": <Optional. Only include if risk level is greater than 0>
}}
Do not include markdown formatting or code fences in your response.
```

Once the reply is parsed into `assessment`, two keys are read directly, and the optional one goes through `.get()`:

```python
risk_level = assessment["risk_level"]
violated_categories = assessment["categories"]
explanation = assessment.get("explanation")
```